After one question errors out, Kofi's logistics assistant either crashes or sends the broken question again along with the dispatcher's next one. He wants a failure to be reported and then forgotten.

The chat loop in the Python client of the MCP (Model Context Protocol) client tutorial, 2026-07-28 version, does this with a rollback. Before each query it records the length of `self.messages`, the conversation sent to Claude through the Messages API. If `process_query`, the method that calls Claude and the tools, raises an exception, the loop deletes everything added since that point and prints the error. Earlier exchanges stay, a follow-up doesn't resend the failed query, and the session carries on to the next prompt.

```python
history_length = len(self.messages)
try:
    response = await self.process_query(query)
    print("\n" + response)
except Exception as e:
    del self.messages[history_length:]
    print(f"\nError: {str(e)}")
```